A target allocation that an advisor recalls from memory carries different weight than one read from the system of record. For that reason, a brief on a household's alternative investments has to say where its IPS (investment policy statement) or model target came from. The connected portfolio platform is checked first and cited when it answers. Because a platform can hold a target and still not surface it, the fallback is to ask the advisor or take a pasted IPS. This order of sourcing belongs to the alts-brief skill of Claude for Financial Advisors, Anthropic's plugin.